Guideline compliance, obvious bugs and historical context are the three angles covered when Anthropic's Code Review Plugin examines a pull request. Compliance with the repository's CLAUDE.md guideline files gets two reviewers, Agents #1 and #2. Bug detection belongs to Agent #3, which concentrates on what the pull request changed and leaves earlier problems aside. Git blame and history are studied by Agent #4 for context-based issues. All 4 agents are launched in parallel by the `/code-review` command.